**Glossary: mapping and routing settings on a self-hosted Claude Managed Agents server**

**Model gateway.** A service that you run and to which the server can send its model calls. A gateway that accepts Claude API requests with one long-lived credential works under the default `anthropic` provider. The remaining cases use `inference.provider: gateway`.

**`inference.gateway.format`.** The request format that the gateway accepts: `anthropic-messages`, `bedrock-invoke`, or `vertex-raw-predict`.

**`inference.gateway.url`.** The gateway's route, shaped by the format.

| Format | URL rule |
| --- | --- |
| `anthropic-messages` | The whole URL of the Messages route, with no `{model}` |
| `bedrock-invoke` | `https://`, contains `{model}`, ends in `/invoke` |
| `vertex-raw-predict` | Ends in `/{model}:rawPredict` |

**`inference.credentials.send_as`.** The header that carries the gateway key, for example `send_as: { header: x-api-key }`. When the setting is absent, the key goes out as `Authorization: Bearer <key>`.

**`model_id_overrides`.** A setting in the Amazon Bedrock, Google Cloud, and Microsoft Foundry provider samples, where it starts out commented. Uncomment it when your cloud account has a model under an ID that differs from what the server sends, and map the Claude API ID to the account's ID. On Foundry, for instance, it handles a deployment with its own name:

```yaml
inference:
  provider: foundry
  foundry:
    resource: my-resource
  model_id_overrides:
    claude-opus-5-6: team-a-opus
```

Here `team-a-opus` has to be a deployment of `claude-opus-5-6`. Each request is built for the model that the agent names, so an override changes the ID and can't swap in another model.